A monthly close shortened by 3 days was one of the results Anthropic cited in November 2025 as evidence that AI agents remove busywork. Bank reconciliation took 90% less time and reporting was 50% faster, according to the article "Building AI agents for startups." The accounting teams got these gains through the Ember AI chat interface from Campfire, an accounting software provider that used Claude.